An optimization specialist has a long backlog of ideas to compare against each other and room for only a couple of trials a week. He asks how far the pace can rise once changes become quick and safe to make. Matthew Shorts, who runs the infrastructure organization at Cox Communications, described the shift at his company in Anthropic's case study on Cox's work with Claude and Accenture, dated June 29, 2026. "You're not doing traditional A/B testing where you do a hundred a year," Shorts said. "You're doing a hundred or more a day, because you've been able to make those changes that much quicker and with less risk." By his account, faster and less risky changes are what raised the count from a yearly hundred to a daily one.